The `create` method on `anthropic.messages` is called with `max_tokens`, `messages` and `model` in the Anthropic Ruby SDK. It returns a message from the Claude API, and that message's `content` is a list of blocks, each with a `type`. Compare the `type` with the symbol `:text` first, and read `block.text` only on a match.

```ruby
anthropic = Anthropic::Client.new
message = anthropic.messages.create(
  max_tokens: 1024,
  messages: [{role: "user", content: "Hello, Claude"}],
  model: Anthropic::Model::CLAUDE_OPUS_5_6
)

message.content.each { |block| puts block.text if block.type == :text }
```